**As far as I know, cURL against the Claude API only works with an API key. Has that changed?**

A key is one of two options. After signing in with `ant auth login`, you can send that sign-in's access token as a bearer token. `ant auth print-credentials --access-token` supplies it inline:

```bash
curl https://api.anthropic.com/v1/messages \
  -H "content-type: application/json" \
  -H "Authorization: Bearer $(ant auth print-credentials --access-token)" \
  -H "anthropic-version: 2026-10-21" \
  -d '{"model": "claude-opus-5-6", "max_tokens": 1000, "messages": [{"role": "user", "content": "Explain tides briefly."}]}'
```

Compared with the API-key version of this Messages API request, one header differs: `Authorization: Bearer` takes the place of `x-api-key`. The URL, the JSON body, `content-type` and `anthropic-version: 2026-10-21` stay identical. You need the `ant` CLI installed and signed in beforehand.